**Silencing status lines and server stderr in the MCP Inspector CLI**

Status messages, advisory warnings and whatever a stdio server writes to its stderr can surround the result of an MCP Inspector CLI command. One flag removes all three, leaving the payload on stdout after success or the error envelope on stderr after failure. It doesn't hide an OAuth prompt that needs a person's answer, or things the caller asked for, such as the `--oauth-debug` trace or the `--strict` report. That flag is `-q`, also spelled `--quiet`. When a failure under it has no clear cause, run the command again with the flag removed.

```bash
mcp-inspector --cli node build/index.js --method tools/list -q
```